Having confirmed that his newsroom's Claude seats were created under one address while logins send another, an IT lead wants to correct the cause. The fix is in the SCIM attribute mapping in Microsoft Entra ID, for Claude Enterprise plans and Console organizations using SCIM provisioning (not Team plans).

1. Go to Entra Admin Center → Enterprise applications.
2. Open the Claude SCIM app, the one with a Provisioning section, not the SSO/OIDC app.
3. Click Provisioning → Edit provisioning → Attribute mappings.
4. Click the row for `emails[type eq "work"].value`.
5. Change the Source attribute to match what single sign-on (SSO) sends, typically `mail`.
6. Check the `userName` mapping and update it if needed.
7. Click "Save."

Saving is not the end: an incremental sync won't update emails, so he must click Restart provisioning on the Provisioning overview page.